**I learned that agents in Claude Managed Agents can only be archived, so I figured nothing there can be deleted. Does that hold for environments and sessions too?**

It doesn't. Environments, sessions, vaults and memory stores all support both removal methods. In the beta SDK for Python and TypeScript, each one has `create`, `retrieve`, `update`, `list`, `delete` and `archive`, found under:

- `client.beta.environments`
- `client.beta.sessions`
- `client.beta.vaults`
- `client.beta.memory_stores`

Go offers the same six as `New`, `Get`, `Update`, `List`, `Delete` and `Archive` on `Environments`, `Sessions`, `Vaults` and `MemoryStores`, all below `client.Beta`. Deleting a session, for instance, is `client.beta.sessions.delete` in Python and `client.Beta.Sessions.Delete` in Go.